**`OrganizationRole` in the Claude API**

`OrganizationRole` is a type in the Claude API's Organization reference. It takes one of nine string values:

```
"admin"
"billing"
"claude_code_user"
"developer"
"managed"
"membership_admin"
"owner"
"primary_owner"
"user"
```

The values are lowercase, and those made of several words join them with underscores, as in `"claude_code_user"`. Note that `"owner"` and `"primary_owner"` are separate values, as are `"admin"` and `"membership_admin"`.